**`items.tools.mcp_toolset`**

`items.tools.mcp_toolset` is the block of the `anthropic_beta_agents` data source that describes an agent's toolset from an MCP server. In the Anthropic Terraform provider, which is in public beta, it has three read-only attributes: `mcp_server_name`, a String; `configs`, an attributes list; and `default_config`, the "Resolved default configuration for all tools from an MCP server."

```
items.tools.mcp_toolset
  configs          (Attributes List)
  default_config   (Attributes)
  mcp_server_name  (String)
```